**With CMEK, can strict tools stand in for JSON outputs?**

*We're a CMEK organization, and I know JSON outputs are off the table on Claude Fable 5.2. My plan is to get schema-shaped data through a tool with `strict: true`. Will that work?*

No, because strict tool use falls under the same restriction. Structured outputs include both strict tool use (`strict: true`) and JSON outputs (`output_config.format`). In an organization with customer-managed encryption keys (CMEK), neither is available for Claude Fable 5.2 or Claude Mythos 5.2, just as neither is for Claude Fable 5.1. Take both settings out of the requests you send from that organization, and validate the model's output in your own code.